A veterinary-software company with a Claude Console organization is three weeks into a Claude Code trial. Its team lead wants to see what each engineer has been doing with the tool, with a rough price beside it, and has been collecting self-reported notes in a shared document.

The Claude Code Analytics API fits this question. Available to Claude Console organizations, it reports Claude Code activity for each user together with an estimated cost. It sits alongside a second option, the beta Usage and Cost Analytics API, whose cost endpoint gives per-user Claude Code cost when called with `products[]=claude_code&group_by[]=actor`. The lead can read activity from the Claude Code Analytics API, treating its cost figure as an estimate, and call `GET /v1/organizations/analytics/cost` for the cost breakdown by person.